**Strict or loose: choosing a style for an Agent Skill**

**Q:** My teammate wants our Agent Skill written as rigid rules throughout. I want it loose throughout. Who's right?

**A:** Neither of you, because you don't have to pick one style for the whole skill. Different parts of an Agent Skill call for different levels of prescriptiveness, meaning how tightly the instructions dictate what the agent does. Match the specificity of each instruction to how fragile the task is. Where several approaches are valid and variation is tolerable, give the agent freedom. Where an operation is fragile, consistency matters, or a specific sequence must be followed, be prescriptive.

Most skills contain a mix of both. Go through yours part by part and calibrate each one independently.